**Q: Our company reaches Claude Opus 5.5 through several vendors, and I'm building a lookup table of model names. Does every vendor need its own entry?**

You need three distinct strings for seven platforms, because only the two Amazon Bedrock options add a prefix.

| Platform | Model ID |
| :---- | :---- |
| Claude API | `claude-opus-5-5` |
| Microsoft Foundry | `claude-opus-5-5` |
| Claude Platform on AWS | `claude-opus-5-5` |
| Claude Models on Google Cloud (Google managed) | `claude-opus-5-5` |
| Claude Models on Google Cloud (Anthropic managed) | `claude-opus-5-5` |
| Amazon Bedrock | `anthropic.claude-opus-5-5` |
| Amazon Bedrock (bedrock-runtime) | `global.anthropic.claude-opus-5-5` |

Watch the AWS rows in particular. Claude Platform on AWS is listed separately from Amazon Bedrock and uses the unprefixed ID, so a single "AWS" entry in your table would be wrong for two of those three options.